**`fallback_credit_token` minted during a server-tool loop**

A `fallback_credit_token`, the beta Claude API token found in a refusal's `stop_details`, has a stricter rule when it was minted partway through a server-tool loop and the partial content was continuable. Such a token may only be redeemed with the appended-assistant form: the original request body plus one `assistant` message holding the partial text and the paired server-tool blocks streamed before the refusal. An exact-body retry can be rejected with a 400 that says the token must be redeemed by continuing the partial response, and the remedy is to resend in the appended-assistant form.